**Q: I learn best from examples. Could you walk me through a concrete app that splits work across parallel Claude requests?**

Picture a material designer application where users upload an image of a part and get a recommendation for the best material. The first instinct is one prompt asking Claude to choose between metal, polymer, ceramic, composite, elastomer, or wood. A parallelization workflow does it differently: the app sends the same image in several simultaneous requests, and each request evaluates the part for only one material type. Each prompt includes criteria relevant to its material, such as strength requirements, temperature resistance, or manufacturing constraints. After all the analyses return, a last request asks Claude to compare them and recommend a material.